A startup CTO likes the idea of having Claude write a short explanation for every chunk in her knowledge base, but she worries about the bill once it runs across the whole corpus in production.

Prompt caching is the feature that addresses this. The Claude Cookbook guide "Enhancing RAG with contextual retrieval" (September 13, 2024) describes prompt caching as helpful for managing the cost of Contextual Retrieval, and as what makes Contextual Embeddings, the practice of adding context to each chunk before embedding it, practical for production use. Platform matters here. When the guide was published on September 13, 2024, prompt caching was available on Anthropic's first-party API, and it was described as coming soon to the partner environments AWS Bedrock and GCP Vertex. The guide's Python notebook calls Claude through the `anthropic` library with an `ANTHROPIC_API_KEY`.